After an upgrade, a camera-rental shop's booking agent began handing tasks to helpers that nobody had created, rather than only to its inventory checker and quote writer.

The older `coordinator` type in Claude Managed Agents (beta) delegated solely to listed agents. On `multiagent_20261001`, `subagents.inline_agents` is on by default and lets the agent define agents of its own, which run on the coordinator's model with all its tools. Disabling it restores the old restriction. With dynamic workflows on (background runs of many agents in phases), the same is needed under `workflows`, because a run doesn't use the `subagents` roster:

```python
multiagent={
    "type": "multiagent_20261001",
    "subagents": {"type": "enabled",
                  "predefined_agents": [inventory.id, quoter.id],
                  "inline_agents": {"type": "disabled"}},
    "workflows": {"type": "enabled",
                  "predefined_agents": [inventory.id, quoter.id],
                  "inline_agents": {"type": "disabled"}},
}
```

With inline agents disabled, `workflows.predefined_agents` must list at least one agent. The full block is sent in one `agents.update()`.